The Claude Security plugin is the on-demand, deep-scan layer among the security tools for Claude Code. When you start it, multiple Claude agents scan either a repository or a diff, such as a branch's changes, a pull request's changes, or a single commit. It produces findings that have been independently reviewed, along with patches that you review and apply yourself. Scan only code that you own or have permission to test.